A ski resort's lift-pass help bot now runs on Claude Opus 5 and has two problems: tickets cost more than planned, and some refund answers are wrong. Its system prompt dates from Claude Opus 4.8.

A prompt audit, meaning a review of the system prompt against the model now running it, fits both problems. Anthropic's support-desk evaluation, reported August 8, 2026, tested patterns common in prompts written for Claude Opus 4.8 and Claude Sonnet 4.6. On Claude Opus 5, the removals fell into two groups.

For cost, delete "verify twice", which cut the cost per ticket by a third, and "be maximally thorough", which cut it almost as much.

For wrong answers, remove a retired thinking setting, rules that contradict each other, and any hand-rolled scratchpad. Each of those three removals restored 7 to 11 points of accuracy.